Six weeks after her logistics company launched Claude Enterprise, Marisa, the IT lead, finds every question landing in her personal inbox. Login trouble, prompt tips and terminal questions from engineers are all mixed together. Anthropic recommends that Claude Enterprise administrators build standing internal support instead, with five parts:

- A dedicated Slack or Teams channel for Claude questions and tips.
- Weekly office hours with power users or champions, the enthusiastic early adopters who help drive adoption in their teams.
- IT helpdesk integration for access and technical issues.
- Monthly user group meetings to share best practices.
- A dedicated Claude Code support channel for developer-specific questions.

Marisa can send login problems to the helpdesk, move tips into the shared channel, and give the engineers their own place to discuss Claude Code.